Architecture decisions are easier to make without ambiguity once a developer knows how feature availability compares between Claude Code and Google Cloud's Vertex AI. Providing that clarity is one goal of a technical webinar on claude.com, which also aims to connect the core capabilities of Claude Code to real development workflows and to pass on best practices for working with it on Google Cloud. Anthropic lists this session as "Ship Code Faster with Claude Code on Vertex AI".